**Backdrops per project or per session, and how to see their names**

A project in the Claude desktop app can have its own animated backdrop behind the chat, and so can an individual session. The Theme Examples plugin from the Claude marketplace works this way, with backdrops assigned one per project or one per session. To find out what its thirty-eight backdrops are called, a user of the plugin types this command:

```
/custom-theme list
```